At $0.50 per million, 100,000 cache reads on Claude Opus 4.8 cost $0.05 (USD). The same tokens billed as 5-minute cache writes, at $6.25 per million, cost $0.625. Which figure applies to a retry depends on a credit token. In Anthropic's example, Claude Opus 5.5 refuses a request that read those 100,000 tokens from cache, and Claude Opus 4.8 counts the prompt identically. Retrying there with the token yields the lower figure through fallback credit, a beta on Claude Platform. Other fallback models have their own read prices.